**Finding help without leaving the terminal**

Someone in the middle of a coding session may wonder whether the tool works with Docker, how custom skills are created, or simply what it is able to do. These questions can be put to Claude directly, worded like "can Claude Code work with Docker?" or "what can Claude Code do?". Asking a "how do I" question is one of the two in-session ways to get help with Claude Code, and typing `/help` at the prompt is the second.